An integration test for a bike-share maintenance planner hangs forever. It starts a large analysis job, then blocks until it sees the message in which the job hands its outcome back to the main agent.

That message never shows up on a stream. The job is a workflow run, started by the agent with dynamic workflows in Claude Managed Agents (beta, `managed-agents-2026-04-01`). Following `workflow_run.status_ended`, the server delivers an ending notice to the agent, and the agent takes a turn on it. The notice itself is not an event on any stream, so waiting for an `agent.thread_message_received` from the run is a mistake.

The test should watch for `workflow_run.status_ended` to learn how the run ended. The events of the agent's turn on the notice do appear afterwards. A run ended by the session being archived or terminated gets no notice and no turn.